Routing "the right workload to the right model at the perfect time" is what working with Google Cloud and Anthropic allows, according to Atlassian's Head of AI Sherif Mansour, who also said "you cannot use one tool for everything." The primary path for that routing across providers is an AI model gateway built on Gemini Enterprise Agent Platform, formerly called Vertex AI. Anthropic's case study places this gateway at the center of Atlassian's internal AI platform, which hosts Claude and scales on Google Kubernetes Engine with Google Cloud GPUs and TPUs.